The Claude Console form for `environment_variable` vault credentials in Claude Managed Agents (beta) leaves body injection off unless it is enabled there, so the secret replaces its placeholder only in headers. A client that puts the secret in the request body, as a form-encoded token request does, then sends the placeholder literally and gets the service's own authentication error. Turn on body injection in the form while creating the credential, or apply this update afterward:

```json
{"injection_location": {"body": true}}
```